Lena, a technical founder, has stuffed everything into one giant prompt: finance expertise, a reminder to log report changes, tone instructions and the long request that her team retypes each week. The Claude Cookbook's AI Chief of Staff, built on the Python Claude Agent SDK, gives each of those jobs to a separate feature under `chief_of_staff_agent/.claude/`.

Specialized work goes to subagents in `agents`, such as the financial-analyst, which works in its own context. Audit trails and compliance guardrails go to hooks in `hooks`, configured in `settings.local.json`; report edits are logged to `audit/report_history.json`. Communication for different stakeholders goes to output styles in `output-styles`. Repeated requests become slash commands in `commands`, such as `/budget-impact`, which expands to a full prompt.

In this example the hooks load only when both setting sources are included:

```python
setting_sources=["project", "local"],
```